**Q: I inherited a Claude Desktop deployment that sets `organizationPluginsUrl`, and I can't find it in the configuration reference anywhere. Did it stop working?**

No, it was deprecated rather than switched off. Claude Desktop v1.25927.0 (2026-08-04) deprecated `organizationPluginsUrl` and took it out of the configuration reference, which is why your search comes up empty. According to that release's notes, the key was still honored, so the deprecation itself did not break the deployment you inherited.

The recommended way to configure organization plugins is the `allowedPluginMarketplaces` key. Use that one for new setups and when you next rework this configuration.